A DevOps lead is preparing to give forty engineers Claude Code. She wants their requests to pass through a service that her team hosts, she wants people to sign in with the company's single sign-on, and she wants telemetry in OTLP format. Her organization doesn't run a gateway product today, and she has been comparing third-party ones.

Anthropic offers its own: Claude apps gateway. It is a self-hosted gateway, a service between Claude Code and the model provider, and it comes with SSO sign-in and OTLP telemetry, which match her list.

Other products remain possible, since Claude Code works with any LLM gateway that exposes a supported API format. Anthropic doesn't endorse, maintain, or audit third-party gateway products, though. It also doesn't support routing Claude Code to non-Claude models through any gateway.